**Stopping Claude Desktop from updating itself**

A Windows administrator at a state agency packages and ships every software version himself, yet Claude Desktop keeps moving to newer versions. On macOS and Windows, the app downloads and installs its own updates by default.

With Claude for Government, he needs to turn this off in two places. The first is the **Block automatic updates** setting on the Config page, which a tenant administrator turns on and locks. The second is the key `disableAutoUpdates`, set to `true` beside `bootstrapUrl` in the configuration profile of each device that should stop updating. On Windows the value is a string:

```text
[HKEY_LOCAL_MACHINE\SOFTWARE\Policies\Claude]
"bootstrapUrl"="https://<claude-for-government-host>/gateway-api/user/bootstrap"
"disableDeploymentModeChooser"="true"
"deploymentMode"="3p"
"disableAutoUpdates"="true"
```

The change takes effect after the app restarts. If he later wants automatic updates back, he has to undo both the setting and the key.